Turning "The term is 30 days." into "The term is 60 days." as a tracked change needs only a number deleted and a number inserted:

```xml
<w:del><w:r><w:delText>30</w:delText></w:r></w:del>
<w:ins><w:r><w:t>60</w:t></w:r></w:ins>
```

The surrounding words stay in their original `<w:r>` run elements. Putting the entire old sentence inside `<w:del>` (the deletion tag) and the entire new one inside `<w:ins>` (the insertion tag) is labeled the bad approach. This good-versus-bad pair comes from the docx skill for Claude, shown in Anthropic's November 19, 2025 article on how to create Skills.